Expect a matching certificate authority (CA) on the original host and on a host added later to a Claude Enterprise MCP tunnel, because the added host uses its first host's CA. Once fingerprints have been gathered from all the installs, the next step in checking the tunnel's CAs is a comparison. The collected fingerprints are set against the entries under **Certificates**, which appears on the tunnel's page.